Over the past year, an accountant used the Claude account on her work email for both client spreadsheets and planning her wedding. Before carrying that history into the company workspace, she wants to know whether anyone at work could read it.

The answer is yes. When a Claude Enterprise domain claim closes a personal account and the user picks "Bring what you can," the organization can access what moves, old conversations included, in the same way it can access the rest of its data. The organization's Primary Owner can export it, for example. The organization's data retention policies also apply to the moved data.

Moving is permanent. If she would rather not hand over that history, "Start fresh" is the other option: none of her existing data goes to the Enterprise workspace, and the personal account's data is deleted.